A tax preparation startup runs a chat helper on the Claude API. Its lead developer is building next year's engineering calendar and wants to know when the preferential handling that the company contracted for will stop. He had assumed that it runs indefinitely.

That handling comes from a Priority Tier commitment, which gives an organization capacity for requests that the API serves ahead of all other traffic. A commitment has a fixed term, and the possible terms are 1, 3, 6, or 12 months. He should find out which of the four lengths the company agreed to and mark the contract end date.

The date matters because Anthropic no longer sells Priority Tier commitments. Existing holders can use the tier through the end of their contract, and anyone who needs guaranteed capacity is directed to contact Anthropic sales.